**A physics tutor that has to be correct**

An education company is building a tutor that walks university students through mechanics derivations. A wrong step misleads a whole class, so the product owner accepts higher spending in exchange for accuracy.

This calls for the capability-first approach on Claude Platform: implement with Claude Opus 5.6, a highly capable model, and optimize for efficiency later. The approach is best for:

- Complex reasoning tasks
- Scientific or mathematical applications
- Tasks requiring nuanced understanding
- Applications where accuracy outweighs cost considerations
- Advanced coding and high-autonomy agentic work

The tutor matches several entries, since it involves mathematical reasoning and ranks accuracy above cost. The developers build on `claude-opus-5-6`, optimize their prompts for it, and evaluate the derivations against their requirements. A more efficient model can be tried once the workflow is refined.